Developers who want to send only new messages on each turn, without adopting the SDK thread helper, can manage Claude API message threads (beta) directly. A cURL command, the CLI, or a plain SDK request all work for this. Two things are required each time. The request body needs a `thread` field, and the request needs the beta header value `message-threads-2026-08-12`. The header isn't limited to the opening turn: the request that creates the thread and all requests that continue it must carry it.